To have Claude Cowork perform a specific task the same way each time, a person can turn their best practices, or their team's expertise, into a repeatable set of instructions stored as a file. That file is a Skill. Describing the task in ordinary words can be enough to bring it into play, as Claude is able to recognize that a skill fits and load it. Typing the skill's name after a slash, as in `/skill-name`, invokes it directly.